# Troubleshooting: "That address is…" messages in Claude Tag Federated agent access

These three messages appear when an organization Owner, or an admin with full Claude Tag management permission, enters an address that another federated connection already holds. An authorization server's audience is its **Issuer URL** value, or its token endpoint when that field is empty.

## "That address is already connected as a gateway."

**Where:** the **Connect an authorization server** dialog.

**Cause:** the token endpoint or **Issuer URL** value is the address of a gateway connected in one of your bundles.

**Fix:** enter the token endpoint and issuer identifier your server publishes. To give the address to the server instead, delete the gateway's connection from its bundle. Then click **Remove** in the gateway's row of the **Gateways** table under **Federated agent access**.

## "That address is registered by a connected authorization server."

**Where:** the **Connect a gateway** dialog.

**Cause:** a connected authorization server uses the address as its token endpoint or audience. A server whose **Issuer URL** is the bare host `https://auth.example.com` holds that address, for example.

**Fix:** enter the host your gateway answers on. To reuse the address for a gateway, first click **Remove** in the server's row of the **Authorization servers** table.

These first two messages enforce one rule. A single address can't serve both roles, because a token sent to the gateway could be replayed to the server as a grant.

## "That address is already a connected authorization server's audience."

**Where:** the **Connect an authorization server** dialog.

**Cause:** the new server's audience is already another connected server's audience or token endpoint.

**Fix:** put the issuer identifier that the new server publishes in **Issuer URL**. If the other server holds that identifier by mistake, remove that server and connect it again with its own issuer URL in place of its old audience.